**Troubleshooting: reviewing earlier output in Claude Code's screen reader mode**

*The screen reader snaps back to the prompt while I read an older reply.*
Your screen reader is tracking the terminal cursor, and Claude Code returns that cursor to the prompt whenever it writes new text. Stop the screen reader from following it. In NVDA, `NVDA+6` stops the review cursor from following the terminal cursor, and a second press of `NVDA+6` restores following.

*I can't tell whether earlier turns are still available.*
In screen reader mode, all printed text remains in the terminal's scrollback, and you can re-read it with review commands or terminal search. Claude Code prints scrolling text instead of fullscreen rendering and disregards the `tui` setting. Attached background sessions behave differently. Attaching with `claude attach` or from agent view uses the terminal's alternate screen, which lacks native scrollback. To leave it, press Left Arrow on an empty prompt, or Ctrl+Z if a dialog has focus.

*Getting to the previous turn means reading through the whole transcript.*
Use your terminal's jump-to-previous-prompt key. Claude Code emits OSC 133 shell-integration markers at turn boundaries, and that key moves between them. In iTerm2 the key is Cmd+Shift+Up. In the VS Code terminal it is Ctrl+Up on Windows and Cmd+Up on macOS. Windows Terminal ships with no key for this, so bind the `scrollToMark` action in its settings. For Kitty and Ghostty, look up the jump-to-prompt key in the terminal's documentation.

*The jump key does nothing.*
Check which terminal you're running. macOS Terminal doesn't act on OSC 133 markers, and Claude Code doesn't emit them at all in WezTerm. In either one, search the scrollback for `you:`, the label that starts each of your messages.